A 400 response is what an organization gets when it uses Anthropic's beta organization API to change the Plugins of a Claude Tag Bundle that is managed in claude.ai. Only some Bundles are managed there. The call in question is the one that swaps out a Bundle's Plugins, `POST /v1/organizations/claude_tag/bundles/{bundle_id}/plugins`, and it is named Update Bundle Plugins.